Complex workflows often span more than one kind of task, for example analyzing data in a spreadsheet and also producing a PDF. Claude can handle such work by using multiple expertise packages at once in the same request, each supplying its own instructions, code and resources. These packages are Claude Skills, and their ability to work together this way is described as being composable.